`programs.efs` is the user profile field that a platform on Claude Platform checks after removing a customer's eligibility mark for Enterprise Frontier Safeguards (EFS). C# and Go spell it `Programs.Efs`. On retrieving the profile, the field usually becomes `null` within seconds, which appears as `None` in Python and Rust, `nil` in Ruby, and `Optional.empty()` in Java. A value that remains after 10 minutes means some features might still be in effect, and the platform should contact its Anthropic account team.